Either side, the app or the user, is able to end the thing that a Sign in with Claude refresh token is attached to. An app in this beta receives the `refresh_token` after requesting `offline_access` and uses it to obtain new ID tokens with no return visit to Claude. The name for what that token belongs to is the sign-in connection.